A support lead reviewing transcripts from her team's Claude setup wants to confirm that the closing reflection questions always open the same way. What wording should she look for?

The discernment-nudge skill in Anthropic's anthropics/skills repository requires one exact lead-in line for its "nudge," the short set of follow-up questions appended to a qualifying answer. The line is "A few things worth a second look:" and the prompts follow it as plain bullets. The skill shows this format:

```
A few things worth a second look:
- How do these CPL estimates compare to benchmarks in my specific vertical?
- Walk me through the reasoning behind the 70/30 split — what assumptions does it rest on?
```

A transcript that uses a different opening line departs from the skill's instructions, which intend the block to read as a light suggestion.